Breaking a hard requirement disqualifies a design option in a trade study; it does not merely earn the option a low score. The claude-for-manufacturing plugin's variant manifest contract sets this rule and calls it a common error to blend disqualification with low scoring. To keep the two apart, `trade-study-report`, the skill that consumes the manifest of design variants, treats the requirement check as its own step outside scoring. That step is named constraint compliance.